Onboarding is the first-run setup for Claude Managed Agents, and it carries prerequisites along with account and region requirements. The architecture that a newcomer meets consists of agents, sessions, environments and vaults. Its minimal end-to-end code path runs in this order:

```
agent -> environment -> session -> stream
```

Vaults belong to the architecture, yet they are not a named step in that minimal path.